**Rust, Claude Messages call: how do I get the HTTP status and headers, not only the message?**

Chain `with_response()` onto the call before you await it. In the Anthropic Rust SDK (beta), that gives you a response value carrying the status, the headers and the body together.

```rust
let response = client.messages().create(params).with_response().await?;
println!("{} {:?}", response.status(), response.headers());
println!("{}", response.into_body().text());
```

Here `params` is an ordinary `MessageCreateParams` value. `response.status()` returns the HTTP status and `response.headers()` returns the headers. When you want the reply itself, `response.into_body()` gives you the body, and calling `text()` on it produces the text that Claude wrote.